Which Claude Managed Agents resource lets a team set up agent work on a schedule, look back at earlier runs, and halt it for a while? Those needs point to a scheduled deployment. Looking back is possible because the deployment keeps a run history, and halting it for a while is possible because it supports pausing. The setup itself lives in the deployment fields, which define the resource. A team that keeps its configuration in a repository can also declare the deployment in a file and sync it with `ant apply` (`ant` CLI 1.30.0 or later).